Every call that a beekeeping assistant's TypeScript backend makes to its Claude Managed Agents memory store began failing with a `400` error after a one-line change. The developer had heard about a new memory beta header and added it to the existing list:

```typescript
// Returns a 400 error on memory store endpoints
betas: ["managed-agents-2026-04-01", "agent-memory-2026-07-22"]
```

The two values cannot be combined. With the July 2, 2026 release, `agent-memory-2026-07-22` replaced `managed-agents-2026-04-01` on memory store endpoints, and a request that sends both gets a `400`. Code that passes `betas` explicitly on memory store calls had to substitute the new value:

```typescript
betas: ["agent-memory-2026-07-22"]
```

The replacement was stated for memory store endpoints specifically. The TypeScript SDK at version 0.110.0 already sent the new header on all memory store calls. Because the header also changes how memories are listed, any paging in progress restarts from the first page.